# How to Inventory Roles and Plugin Shares with the Anthropic Go SDK

This procedure reads an organization's RBAC (role-based access control) roles, their permissions, its plugins and each plugin's shares. It uses only GET requests in the Anthropic Go SDK. In the code, `client` is an SDK client, `ctx` is a `context.Context`, and each query variable has the params type named in its step.

1. **List the roles.** `client.Organization.RBACRoles.List` takes `anthropic.OrganizationRBACRoleListParams`, calls /v1/organizations/rbac_roles, and yields `*pagination.PageCursor[anthropic.RBACRole]`. When you already hold a role ID, `RBACRoles.Get(ctx, rbacRoleID)` fetches that `*anthropic.RBACRole` from /v1/organizations/rbac_roles/{rbac_role_id}.
2. **Read each role's permissions.** Call `RBACRoles.Permissions.List` once per role with the role ID and `anthropic.OrganizationRBACRolePermissionListParams`. The path is /v1/organizations/rbac_roles/{rbac_role_id}/permissions, and the page holds `anthropic.RBACRolePermission` items.
3. **List the plugins.** `client.Organization.Plugins.List` accepts `anthropic.OrganizationPluginListParams` and returns `*pagination.PageCursor[anthropic.Plugin]` from /v1/organizations/plugins. For a single plugin, `Plugins.Get` takes the plugin ID plus `anthropic.OrganizationPluginGetParams` and returns `*anthropic.Plugin` from /v1/organizations/plugins/{plugin_id}.
4. **Read each plugin's shares.** `Plugins.Shares.List` needs the plugin ID and `anthropic.OrganizationPluginShareListParams`. It requests /v1/organizations/plugins/{plugin_id}/shares and returns `*pagination.PageCursor[anthropic.PluginShare]`.

```go
roles, err := client.Organization.RBACRoles.List(ctx, roleQuery)
perms, err := client.Organization.RBACRoles.Permissions.List(ctx, rbacRoleID, permQuery)
plugins, err := client.Organization.Plugins.List(ctx, pluginQuery)
shares, err := client.Organization.Plugins.Shares.List(ctx, pluginID, shareQuery)
```

Check `err` after each call in real code. Note that `RBACRoles.Get` takes no query argument, while `Plugins.Get` requires one.